Ten Claude model names sit on a whiteboard at a company that makes knitting pattern software, and the team lead plans to hand out ten reading assignments, one Anthropic document per engineer. Only five documents turn up.

Nothing is missing. Anthropic's system cards, the documents with detailed documentation of Claude models, sometimes name two models in one title. Five of the cards listed on the Claude Platform "Model cards" page do so:

- Claude Opus 5.6 and Sonnet 5.6 System Card
- Claude Fable 5.2 and Mythos 5.2 System Card
- Claude Fable 5.1 and Mythos 5.1 System Card
- Claude Fable 5 and Mythos 5 System Card
- Claude Haiku 3.5 and Sonnet 3.5 System Card

The whiteboard's ten names are exactly these five pairs, so the lead assigns two engineers to each card. All five links are at https://platform.claude.com/docs/en/resources/overview.